**Account-level RTMS token grants in Zoom**

Account-level token grants for Zoom RTMS use one environment variable that the partner-built Zoom plugin for Claude ties to Server-to-Server OAuth, abbreviated S2S OAuth. Per the plugin's RTMS reference in anthropics/knowledge-work-plugins, a deployment in S2S OAuth mode must set it, and the value to enter appears in Zoom Marketplace among the Server-to-Server OAuth app credentials. That variable is named `ZOOM_ACCOUNT_ID`.